**I've got hundreds of docs about this quarter. Which one should I hand Claude Cowork first so its research goes somewhere useful?**

Pick a project tracker or a kickoff doc. Claude pulls search terms from what it reads, so a document that names people, channels and files gives it more threads to follow across your tools. After you've connected the tools you want it to reach, tell it to work outward with an instruction like this:

> Follow each person across their channels, emails, and documents they reference. Check data against other sources.

In Claude Academy's example, a Q3 project tracker led Claude to the #platform-consolidation Slack channel, where a kickoff thread identified the core team.